Someone starting a presentation with no slides yet can get a whole first draft from one request. With a blank deck open, a prompt like "Build an internal project update presentation with timeline and next steps" yields a draft that is logically structured and uses professional defaults, and it is ready for further refinement. Full deck generation of this kind is a feature of Claude for PowerPoint, the Anthropic add-in for Pro, Max, Team, and Enterprise plans.